**My vendor isn't in MCP's list of products for Enterprise-Managed Authorization. Anywhere else to look, ideally including the apps that request the tokens?**

Try the Cross-App Access directory on oauth.net, at https://oauth.net/cross-app-access/. It is a community list of implementations of ID-JAG, the Identity Assertion JWT Authorization Grant that the MCP Enterprise-Managed Authorization extension relies on, and it also covers requesting applications.

That makes it a complement to MCP's own product table, which tracks two roles: identity providers that issue ID-JAGs and authorization servers that accept them. MCP's table isn't comprehensive, so your vendor's absence from it doesn't mean the vendor lacks support. For which MCP clients implement the extension, the MCP client matrix gives current status.